The Meeting.ai connector for Claude, which gives Claude access to a user's meeting summaries, transcripts, and visual notes, provides 17 tools. Their names fall into four groups by prefix. Ten tools begin with `meetings_`, three begin with `drive_`, two begin with `contacts_`, and two begin with `workspace_`, which makes the meetings group the largest of the four.